The P&L (profit and loss) narrative of month-end-prep, a skill in Anthropic's Small Business plugin, has six parts:

1. Headline: one sentence.
2. Revenue: what drove the number, naming products, services or customers if the data shows concentration.
3. Gross margin: whether it held, rose or compressed, and the main reason.
4. Key expenses: any line that moved more than 10% month over month or is outside the normal range, one sentence each.
5. Bottom line: net income versus the prior month, asking whether the owner has a target to compare.
6. Watch list: 1–3 things to monitor next month.